**Today's GA4 numbers look low. Outage or just lag? Anything in the Automations.app plugin for that?**

The ga4-freshness-realtime-triage skill in GA4 Skills by Automations.app is the one for that question. It handles Google Analytics 4 (GA4) realtime monitoring, daily and intraday data freshness, delayed processing and attribution revisions. The skill separates three situations: data that is unavailable, figures that are provisional, and incidents that have been verified. Low numbers for the current day are the kind of case where that distinction matters. The plugin is listed on the Claude marketplace and is independent of Google.